Filing a help desk ticket and pulling the previous week's metrics into a status update are repetitive tasks that a general agent can be trained to handle, which spares people from remembering a specialized tool. An agent whose purpose its users cannot put into words may be due for retirement. Both pieces of advice on giving agents clear roles come from Anthropic's article on how Slack builds human-agent teams.